**Briefing: "Claude in Microsoft Foundry: Tool Integrations in Practice"**

*What it is.* "Claude in Microsoft Foundry: Tool Integrations in Practice" is an on-demand webinar listed on claude.com. Its featured speakers are Amanda Wong of Applied AI at Anthropic and Haoran Cheng, a Product Manager at Microsoft.

*The premise.* Anthropic's description opens with a limit of prompting: "A single well-crafted prompt only gets an agent so far." The session shows how to take agents further with the tool integrations available for Claude in Microsoft Foundry hosted on Azure. Workflows are built from scratch, with attention to the setup choices that matter most and how to get them right from the start.

*The five tools.* The webinar explains how each of the following works on Claude in Microsoft Foundry hosted on Azure:

- tool search, with which an agent picks the right tool
- the MCP connector, through which an agent calls an external tool
- web search
- web fetch
- structured outputs, which shape the result that an agent returns

*Configuration and data.* Setup runs through the whole session. Viewers learn how to confirm that their own setup is correct, and they see the checks that get all five tools running correctly the first time. The MCP connector receives separate treatment on the question of data: according to the webinar, the connector's scoping controls what data leaves a user's Azure environment, and the session covers how that control works.